A backend developer named Tomasz inherited a Python service that calls Claude through an older major version of Anthropic's Python package. He wants to move it to the current major version and would rather not hunt down every change by hand.

Claude Code 2.1.239 added a command for this job. `/claude-api upgrade` migrates Python projects from `anthropic` 0.x to 1.x. It belongs to `claude-api`, a skill bundled with Claude Code. Tomasz opens his project directory, runs `claude`, and enters:

```
/claude-api upgrade
```

The same release updated the skill's Python reference for 1.x. One difference it records concerns timeouts: in 1.x they use `anthropic.Timeout`, not `httpx.Timeout`. When Tomasz reviews the migrated service, any timeout he sees should be written with `anthropic.Timeout`.